**The grant tests for our self-hosted Claude Managed Agents deployment include one with another audience. I can't work out how to stage that in Keycloak. Is there a trick?**

Changing the MCP server's URL covers it. Each client scope in the realm has an **Audience** mapper with the MCP server's URL in **Included Custom Audience**. Change that URL in every scope's mapper, then have the test agent call a tool. The session's deployment log must have `did not accept`.

Restore the URL afterward, and check that the same call works. Both calls need a new session and a vault credential with every scope. This change can stop any agent, so when you repeat the test after an upgrade, do it while no agent works.